Designing miniprotein binders against a target and screening them involves a mix of CPU and GPU work. Preparing the target (step 0) needs only a CPU, as does the later stage of scoring, pose agreement and clustering (step 4). Between them sit three GPU stages: generating backbones (step 1), designing sequences (step 2, which is light) and re-predicting complexes (step 3, where most of the time goes). This numbering opens the step catalogue, `steps.md`, of binder-gauntlet in the anthropics/life-sciences repository on GitHub.